**Can I pull my app's prompts and responses from the Compliance API?**

*Our backend calls the Claude API with an API key. I've been told the Compliance API can return conversation content, so I expected to fetch those requests too.*

That conversation content is Claude Enterprise content. The Compliance API's chat, message, file, and session endpoints serve Claude Enterprise only. For Claude Console workloads, and for Claude API workloads authenticated with an API key like yours, you get administrative and resource events through the Activity Feed, the log of who did what and when. Prompt text and model responses from those workloads are not exposed through the Compliance API. The exception is a flagged message that the Safety Cases API returns.